**Q: Can a fix with an `UNSURE` claim still ship as a patch from the Claude Security plugin?**

No. In the Claude Security plugin for Claude Code, the script `patch_artifacts.py` renders patches from the `patches.json` record, and it refuses the record if a `patch_written` unit has any claim that is not `CONFIDENT`. It refuses the same way when such a unit lacks one of its claims (`targeted`, `no_new_vulnerability`, `behaviour_unchanged`), omits `untested` or `attack_paths`, or carries an attack path that is not set aside. A written patch therefore cannot sit beside an `opened` or `still_reachable` path. A refusal means exit code 1 and a message naming the field.